**Changing a listed connector or plugin without resubmitting**

A developer whose MCP server or plugin is already listed in the Claude directory may wonder whether each change means sending a fresh submission to Anthropic. It does not: altering a listed server's tools or a listed plugin's files needs no resubmission. Ongoing upkeep of the listing belongs to its owner and happens in the same place the original submission was made, the developer portal at claude.ai/directory/manage.